Fail the request, or discard the affected reasoning and carry on: a production harness on a Claude API model with preserved thinking, Claude Mythos 5.2 for example, has to pick one response to edited history. Preserved thinking ties each thinking block to the exact conversation sent before it. Failing is spelled `"error"` and is allowed only when no known cause remains unfixed. Carrying on is spelled `"drop_block"` and counts as a temporary measure. Both are values of `prefix_mismatch_behavior`, which needs its enabling header and a value that the developer sets by hand.